A thread in the Claude Messages API (message threads, in beta) keeps a conversation on the API side so that later requests carry only new messages. Two time limits apply. Developers should plan for expiry 5 minutes after the last response that the API stored. Separately, the API deletes every thread no more than 1 hour after its last use. Since a thread is best-effort, the application holds on to the whole conversation as well.